**Windows message loop in the Zoom Video SDK for Windows**

The Windows message loop is mandatory for apps that use the Zoom Video SDK for Windows, according to the `video-sdk/windows` skill in the partner-built Zoom plugin (Anthropic's knowledge-work-plugins repository). The SDK relies on the Windows message pump to deliver its callbacks. If the app has no message loop, callbacks are queued but never fire. The skill covers the requirement in its guide `troubleshooting/windows-message-loop.md`.